Adaptive thinking lets a Claude model decide how much to think, with the effort parameter steering that decision. On Claude Mythos 5 it is always on, and effort defaults to `high` on the Claude API. Adaptive thinking is distinct from extended thinking, which is the manual mode on earlier models that uses `budget_tokens`.